**Choosing the SSH engine and SSH client program in Claude Desktop**

The SSH connection engine in Claude Desktop can be set to one of three values: `auto`, `system-openssh` or `builtin`. The enum that carries this choice is `sshTransport` (JSON path `codeSurface.sshTransport`), which arrived on 2026-09-10 in v1.52386.0. Naming the SSH client program is a separate setting that shipped a few days earlier, on 2026-09-04 in v1.46388.1: the string key `sshClientPath`, found at `codeSurface.sshClientPath` in JSON. Each of the two managed configuration keys was marked beta at its release.